A strategy analyst at a bank in Türkiye wants to know how a peer thinks about using advanced AI under local rules on where systems and data may be kept.

Akbank commented on this in Anthropic's announcement of Claude via AWS AI Factories, which runs Claude on AWS-operated infrastructure in a customer's own data center. Akbank said that, like other banks in Türkiye, it "operates under strict local regulations on where its systems and data must reside." It sees "significant potential for Claude running on AWS in our data centers" to help its teams "resolve customer requests faster and better manage risk." The bank also called AWS AI Factories "an important opportunity to build the sovereign infrastructure we need in Türkiye." The analyst should note that Akbank's statement describes potential and opportunity, and does not report results.